The table that holds agent conversations at Ingrid's travel startup grows every week. As the database administrator, she had assumed that old sessions would eventually be cleaned out by the library that wrote them.

They won't be. The table is filled by a Claude Agent SDK `SessionStore`, an adapter that mirrors session transcripts to a backend such as an object store, a key-value store or a database. The SDK never deletes from that store on its own, and retention is the adapter's responsibility.

Ingrid has two ways to handle it. She can use the backend's expiry or lifecycle mechanism, or she can run scheduled cleanup, with the retention period set according to whatever compliance requirements apply. Until she or the adapter's author sets up one of these, mirrored transcripts stay in the table.